Andrew McNamara, Shopify's Vice-President & Head of Machine Learning, said in Anthropic's Shopify case study: "Claude Code has transformed how we build internal tools at Shopify." He explained that it was heavily used across the company because it integrates directly with Shopify's platform for standing up tools. McNamara added that everyone was more efficient from using these models, not only in coding but also in content creation, email writing and other uses.